**Who decides whether an MCP request becomes a task**

The choice belongs to the server alone. In the Model Context Protocol Tasks extension as accepted in SEP-2663 (created 2026-04-27), a client has no way to express a task preference on a request. Its capability declaration shows support and is not a demand for a task. Once the extension is negotiated, the server judges each supported request separately. It can answer with the standard result, for example `CallToolResult`, or it MAY answer with a task handle for polling, the `CreateTaskResult`. Authoritative requirements live in the current MCP specification.